Lucia opens the pull request of fixes that her automated reviewer created and finds no test results on it. Its workflow run reads "Action required" and lists no jobs, and she suspects a broken CI setup.

This is expected with the pull request review crew (`pr-review-crew` in anthropics/claude-quickstarts). A pull request opened with the GitHub Actions token gets a workflow run that waits as "Action required", with no jobs, until someone approves it. The crew's stacked pull request, the one carrying its fixes, is opened that way, so it shows no checks at first.

Lucia has three ways to get them going. She can approve the waiting run, push to the pull request, or close and reopen it.